**I like isolating things, so I was going to register a second OAuth app in the Claude Console just for our connector. Any downside?**

Yes: duplicate accounts. With signing in with Claude (beta), every OAuth app assigns a person its own identifier, called `sub`. Someone who signs in on your website through one app and signs up while adding your connector through another shows up with two different `sub` values, and you can end up with two accounts for one person. Use a single OAuth app in the Claude Console for both your product and your connector. The test server is a different matter, as it gets a separate test app of its own.